Extended thinking on the Claude API is requested by setting `thinking.type` to `"enabled"`. Model support for that value is limited: only Claude 4.6 and earlier models and Claude Mythos Preview accept it. The value is distinct from `"adaptive"`, which selects adaptive thinking. Even on a model that accepts `"enabled"`, the setting cannot be combined with `max_tokens: 0`, the form of request used to pre-warm the prompt cache. That pairing returns an `invalid_request_error`.